**Q: Claude keeps stopping my Claude Science analysis to ask permission before running code. Can I turn those prompts off?**

You can make them less frequent. Find the permission setting in the message box and change it from **Manual** to **Auto**, and Claude asks less often. Auto reduces the prompts, so don't count on it removing every one.

The prompts are a normal step in a Claude Science analysis, where Claude runs code to work on the data you attached. Whenever Claude does ask before it runs code, check the code and then approve it so that the analysis can go ahead.